**We run our Claude Enterprise MCP tunnel on three clusters. One test tool call came through fine, so are we done?**

No, unless the procedure you're following names a specific install to test. Otherwise, read the `mcp-proxy` log on each cluster, and repeat the tool call until every one of the three shows a new `request completed` line. The same rule covers several hosts. Remember to run the log command within 2 minutes of each call. If this is a research preview tunnel in claude.ai, the test instructions apply only on release 3.0.0 or later.